Contractors at Sofia's consultancy belong to several Claude Console organizations and often pick the wrong one when logging in to Claude Code. She hopes one setting will both steer them and shut out the others.

It only steers. When `forceLoginOrgUUID` holds a single Console organization ID, found at platform.claude.com/settings/organization, Claude Code pre-selects that organization on the Console sign-in page. Sofia can't rely on it to restrict Console logins. At startup, Claude Code doesn't check which organization a saved Console credential belongs to, and a developer already logged in to Console stays logged in after `forceLoginMethod` or `forceLoginOrgUUID` is deployed.

A saved Console API key can still be blocked in two cases: on a machine that also requires the Claude apps gateway sign-in, or in a session that selects a cloud provider.